**Q: Our internal notes say to watch for "Claude Code didn't send your claude.ai login", but nobody sees that text anymore. Did it go away?**

Your notes describe older versions. Before Claude Code v2.1.315, a refused prompt or file upload printed one message that started with `Claude Code didn't send your claude.ai login`. From v2.1.315 on, a refused request where the claude.ai login wasn't sent shows one of these instead:

```text
Your organization's settings need an update. Ask your administrator to fix the API key helper configuration.
Couldn't load your organization's settings. Check your connection, then restart Claude Code.
Restart Claude Code to finish signing in.
```

Update the notes to list these three, and keep the old wording only for machines running a version earlier than v2.1.315.